**Anthropic's reporting of EU monthly active recipients**

Two articles of the DSA shape what Anthropic says publicly about the size of its audience in the European Union. One concerns publication, and the other supplies a number for comparison.

Article 24(2) is the publication side. In accordance with its obligations under that article, Anthropic makes information available on the average "monthly active recipients" of its online services in the European Union. The measure is an average, and the window over which it is calculated is six months long.

Article 33(1) is the comparison side. It sets out a threshold of 45 million, and Anthropic holds its EU average up against that figure.

For the six-month period that ended on 31 October 2025, Anthropic carried out the calculation and concluded that its average monthly active recipients in the EU fell well below 45 million. The conclusion was expressed relative to the Article 33(1) threshold, and it belongs to that particular period.

The exercise repeats. Anthropic continues to watch the number of average monthly active recipients of its services in the EU, and updated information will be published at least every 6 months. The words "at least" make six months the longest planned gap between updates.

| Element | Detail |
|---|---|
| Publication obligation | Article 24(2) of the DSA |
| What is measured | Average monthly active recipients in the EU |
| Calculation window | Six months |
| Threshold | 45 million, Article 33(1) of the DSA |
| Result for the period ending 31 October 2025 | Well below the threshold |
| Updates | At least every 6 months |